**I want to add Anthropic's clear-reporting text to a Claude Fable 5.2 system prompt that already has a writing style section. Just paste it underneath?**

Prune the existing section first. Claude Fable 5.2 sticks closely to style rules for writing, so rigid limits show up in the output. A hard rule such as "one instruction per sentence, in 20 words or fewer" can leave the model's prose choppy.

Go through your current rules and delete the ones you no longer need. After that, add the system prompt text that asks for clear, self-contained final reports. Make system prompt changes like these in new conversations only, because resuming a stored Claude Fable 5.2 conversation after changing `system` can fail the prefix check with a 400 error.